A terminal assistant might echo Claude's prose and the arguments of each tool call as they form. With the beta tool runner in `@anthropic-ai/sdk` (TypeScript) and `stream: true`, both come through the same event type but live in different fields: prose in `text`, argument fragments in `partial_json`. Argument fragments appear without delay only for a tool with eager input streaming enabled; otherwise they come in a burst at the end. The code filters for `content_block_delta` and branches on `text_delta` versus `input_json_delta`.

```typescript
for await (const event of messageStream) {
  if (event.type !== "content_block_delta") continue;
  if (event.delta.type === "text_delta") process.stdout.write(event.delta.text);
  if (event.delta.type === "input_json_delta") process.stdout.write(event.delta.partial_json);
}
```